Two delete calls in the Compliance API draw on a delete budget for the parent organization in addition to the shared limit of 600 requests per minute:

```text
DELETE /v1/compliance/apps/projects/{project_id}
DELETE /v1/compliance/apps/chats/files/{claude_file_id}
```

The budget applies when the project is in the new projects experience, or when the file belongs to such a project. A 429 from this budget carries `retry-after: 1`. That figure is just a minimum wait, so a client that sees the 429 again backs off exponentially.